A travel agency's booking assistant reaches its fare database through an MCP tunnel in Claude Enterprise. A developer committed a connect token to a shared repository, and the tunnel has several tokens. The team needs to disable the right one and know what will stop working.

Revoking is an Owner's job. On the tunnel's page, opened from **Organization settings > Tunnels** in claude.ai, the Owner looks under **Connect tokens**, or under **Setup tokens** when a setup token leaked. The page shows a partial **Token** value for each entry, which the Owner matches against the leaked one. The Owner then selects **Revoke** in that token's three-dot menu.

Expect an interruption. Each cluster or host that uses a revoked connect token disconnects until it gets a new one, so the booking assistant's installs on that token stay offline until an engineer deploys replacements.